**A curl command for setting work item metadata**

*Could someone paste a working shell example? I just want to set one key on a work item in my self-hosted environment, calling Anthropic directly.*

This calls the Claude API's beta Update Work Item endpoint and sets the key `foo` to `"string"`:

```bash
curl https://api.anthropic.com/v1/environments/$ENVIRONMENT_ID/work/$WORK_ID \
    -H 'Content-Type: application/json' \
    -H 'anthropic-version: 2026-10-21' \
    -H 'anthropic-beta: managed-agents-2026-04-01' \
    -H "Authorization: Bearer $ANTHROPIC_API_KEY" \
    -d '{"metadata": {"foo": "string"}}'
```

Set `ENVIRONMENT_ID` and `WORK_ID` to your environment and work item. `ANTHROPIC_API_KEY` has to hold a Claude API key, since the endpoint rejects the environment key and the work item's `secret`. The `metadata` you send is merged into what's already stored. On Claude Platform on AWS or Claude Models on Google Cloud (Anthropic managed), the URL and credentials are different.